**Finding the argument in someone else's slides**

Grace has inherited a long strategy deck from a product manager who moved to another team. She has clicked through it twice and still cannot say how the opening slides lead to the recommendation at the end.

Claude for PowerPoint does more than create slides. The add-in can read an entire existing presentation and summarize the argument that it makes, slide by slide. With the deck open, Grace asks Claude for that summary and follows the reasoning from the first slide to the last. If one step still puzzles her, she can ask a targeted question about it, and Claude searches the deck's content and gives a direct answer.